**How do I declare the file editing tool in a Claude request? What name and type?**

Put it in the `tools` array of your Messages API request. The text editor tool's name is `str_replace_based_edit_tool`, and its `type` is a versioned string such as `text_editor_20250728`. The two values differ, so take care not to swap them: the type identifies the tool version, while the name is what appears in the `tool_use` blocks Claude sends back. In the Python SDK, this argument goes to `client.messages.create`:

```python
tools=[
    {
        "type": "text_editor_20250728",
        "name": "str_replace_based_edit_tool",
    }
]
```

Send it along with a user prompt that may call for examining or changing files, for example a request to fix a syntax error.